**Q: When Claude Code pops up a question for me and I step away from my desk, it just sits there. Didn't it use to carry on without me?**

It did before version 2.1.200. That release of Claude Code changed `AskUserQuestion` dialogs, the prompts in which Claude puts a question to you, so that they no longer auto-continue by default. Continuing after a period of inactivity became something you choose: open `/config` and opt into an idle timeout. Until you enable that timeout, the dialog does not move on by itself, which matches the waiting you are seeing.